Everything on the command line of the Claude API Rust quickstart is done with Cargo: create, add, add, run. Creation is `cargo new claude-quickstart`, followed by `cd claude-quickstart`. Execution is `cargo run`, after the contents of `src/main.rs` have been swapped for the quickstart code. The two additions in the middle differ in one respect: the Anthropic Rust SDK takes no flags, whereas Tokio gets a comma-separated feature list naming `macros` and `rt-multi-thread`.

```bash
cargo add anthropic
cargo add tokio --features macros,rt-multi-thread
```